Some business intelligence (BI) work is done in code, with a project assembled from YAML and SQL resources that are arranged as a declarative DAG (directed acyclic graph). That is how the Claude marketplace listing for the Rill plugin characterizes the platform it supports: a code-first BI tool whose projects take exactly this form, named Rill.